Samir, a sales consultant, is setting up a client's growth tooling and wants to see what Claude can call for prospects, excluded entries and running processes. The Revnu connector, which links Claude to the Revnu AI growth agent, has three small groups of tools for these. The lead tools are `lead_get`, `lead_note_add`, `lead_update` and `leads_list`; only the last uses the plural `leads`. The blocklist tools are `blocklist_add`, `blocklist_list` and `blocklist_remove`. The workflow tools are `workflow_delete` and `workflow_pause`. That makes four, three and two tools, nine in total out of the connector's 24. The two workflow names match what the listing says Claude can do with existing workflows, which includes pausing and deleting them.